**Worked example: an optional search tool in the Anthropic Python SDK**

This example adapts the web search demo from the Claude Cookbook "Tool choice" notebook (published May 15, 2024). The tool is a placeholder that performs no real search.

First comes the tool definition, which the Claude Messages API expects as an object with `"name"`, `"description"` and `"input_schema"`. The schema has type `"object"`, gives every property a type and a description, and lists mandatory inputs under `"required"`.

```python
from datetime import date
from anthropic import Anthropic

client = Anthropic()

web_search_tool = {
    "name": "web_search",
    "description": "A tool to retrieve up to date information on a given topic by searching the web",
    "input_schema": {
        "type": "object",
        "properties": {
            "topic": {"type": "string", "description": "The topic to search the web for"},
        },
        "required": ["topic"],
    },
}
```

Next is the request. Its system prompt makes existing knowledge the default, reserves search for uncertain or apparently future matters, and embeds today's date through an f-string. The `tools` parameter takes a list, so further definitions would sit beside this one.

```python
def chat_with_web_search(user_query):
    system_prompt = f"""
Answer as many questions as you can using your existing knowledge.
Only search the web for queries that you can not confidently answer.
Today's date is {date.today().strftime("%B %d %Y")}
If you think a user's question involves something in the future that hasn't happened yet, use the search tool.
"""
    response = client.messages.create(
        system=system_prompt,
        model="claude-haiku-5-5",
        messages=[{"role": "user", "content": user_query}],
        max_tokens=2048,
        tool_choice={"type": "auto"},
        tools=[web_search_tool],
    )
    for block in response.content:
        if block.type == "text":
            print(block.text)
        elif block.type == "tool_use":
            print(block.name, block.input)
```

The closing loop tests `block.type` and ignores position. Claude Haiku 5.5 (`claude-haiku-5-5`) may place a thinking block before the text or `tool_use` block, as it did in the notebook's `auto` tweet examples, and this loop passes over such a block.